**Agent on Claude Mythos 5.2, Claude Managed Agents. Valid advisor models?**

Two: `claude-fable-5-2` and `claude-mythos-5-2`. The same pair is all that an agent on Claude Fable 5.2 accepts. The advisor is the model the session's primary thread consults mid-turn, and the usual default, `claude-opus-5-6`, is not accepted for agents on either of these models.

When you move an existing agent to Claude Fable 5.2 or Claude Mythos 5.2, set the advisor's `model` to one of the two IDs:

```json
{"type": "multiagent_20261001", "advisor": {"type": "enabled", "model": "claude-mythos-5-2"}}
```

That is the agent's `multiagent` block in the Managed Agents beta. An invalid pairing returns a 400 when the agent is saved. Agents on these models pair only with redacted advisors, so your client sees `[{"type": "redacted"}]` instead of the advice.